Omar's trace collector turns away any request that lacks a credential. As the site reliability engineer for a travel booking site, he needs each export delivery to carry one, and he also wants to know what he will be able to read back afterward.

The Anthropic Terraform provider covers this with the `headers_wo` argument of `anthropic_telemetry_destination`. It is a sensitive, write-only map of strings holding request headers that the API sends with every delivery, typically the collector's authentication header, such as `authorization`:

```terraform
resource "anthropic_telemetry_destination" "collector" {
  endpoint_url       = "https://gateway.example.com"
  workspaces         = { all = {} }
  headers_wo         = { authorization = "COLLECTOR_CREDENTIAL" }
  headers_wo_version = 1
}
```

The URL and credential are placeholders. The API never returns header values. Reads show only `header_names`, so Omar can confirm that `authorization` is registered but cannot read its value back.